Don't revoke any certificate yet if you're responding to a leak and need to check an older research preview MCP tunnel in Claude Enterprise. "Older" here means a release before 3.0.0, and the rule covers tunnels that show a **Beta token** or the text "Use connect tokens for this tunnel" on their page. For those, the check is something you request from your Anthropic account team, and certificate revocation waits until then.